If a Claude Desktop user sees a limit under **Settings > Usage** but gets no notice above the message box when nearing it, one cause is the reset time that the LLM gateway reported. The notice depends on a reset time that lies in the future, so a missing or past time suppresses it. The gateway supplies that time in the `resets_at` field of the limit's entry in its `GET /api/oauth/usage` response, in ISO 8601 format, such as `"resets_at": "2027-02-01T00:00:00Z"`.